# Setup of the Zoom plugin's manual RTMS example

The manual WebSocket example in the Zoom plugin's RTMS skill (anthropics/knowledge-work-plugins) is a JavaScript program built on three modules: `ws`, `crypto` and `express`. Its Zoom credentials come from the environment variables `ZOOM_CLIENT_ID`, `ZOOM_CLIENT_SECRET` and `ZOOM_SECRET_TOKEN`. The server listens on the port given in `PORT`, and on 3000 when that variable is not set.

```javascript
const WebSocket = require('ws');
const crypto = require('crypto');
const express = require('express');

const CLIENT_ID = process.env.ZOOM_CLIENT_ID;
const CLIENT_SECRET = process.env.ZOOM_CLIENT_SECRET;
const SECRET_TOKEN = process.env.ZOOM_SECRET_TOKEN;
```